**`claude-opus-4-1-20250805` in the Anthropic Java SDK**

`claude-opus-4-1-20250805`, the model ID for Claude Opus 4.1, was added to the Anthropic Java SDK in version 2.3.0 on 2025-08-05. The same version removed older deprecated models from the SDK. Claude Opus 4.1 was itself marked as deprecated later, in version 2.37.0, which was released on 2026-06-05.